**Who submitted a spend limit increase request?**

The submitter of a spend limit increase request in the Claude API's beta organization endpoints takes one of two forms: `BetaSpendLimitUserActor` or `BetaSpendLimitScopedAPIKeyActor`. This information concerns where the request came from, which is separate from who later approved or denied it. The type that names the submitter, and allows either form, is `BetaSpendLimitIncreaseRequestActor`:

```
BetaSpendLimitIncreaseRequestActor = BetaSpendLimitUserActor or BetaSpendLimitScopedAPIKeyActor
```